Someone writing a dashboard that launches code-cleanup agents for a design agency wants to know the minimum to collect from a user to hand over a GitHub project. She also planned to read the credential back later from the session details instead of storing it.

In Claude Managed Agents (beta), a `github_repository` session resource clones a repo into the session container, and it has three required fields. `type` is the string `"github_repository"`, `url` is the GitHub repository URL, and `authorization_token` is a GitHub Personal Access Token with repository access.

A minimal entry for the `resources` list in Python:

```python
resource = {
    "type": "github_repository",
    "url": "https://github.com/owner/repo",
    "authorization_token": os.environ["GITHUB_TOKEN"],
}
```

Her read-back plan will not work, because the token is never echoed in API responses. The dashboard needs to keep its own copy for later sessions.